**`failed_checks` on an `active` storage region**

`failed_checks` on a region whose customer-owned storage status is `active` lists the checks that the latest reported daily verification of the bucket failed. The array is empty when that verification passed. This field belongs to the Google-managed data controls in the Claude API, the beta object that holds a user profile's key and Cloud Storage bucket settings for Claude on Google Cloud's Agent Platform. An `active` status therefore does not guarantee an empty list: the region can apply the bucket and report failed checks at once.